A consultant is moving a city library's document assistant onto Microsoft Foundry. Her old script for viewing uploaded files called `api.anthropic.com` with a bearer token, and she needs to know what to change for the new home.

Two things differ when calling Claude's List Files endpoint (`GET /v1/files`) on Microsoft Foundry: the URL and the authentication header. The hostname begins with the Foundry resource name, the path gains an `/anthropic` prefix, and the key goes in an `api-key` header in place of `Authorization: Bearer`.

```bash
curl https://$ANTHROPIC_FOUNDRY_RESOURCE.services.ai.azure.com/anthropic/v1/files \
    -H 'anthropic-version: 2026-10-21' \
    -H "api-key: $ANTHROPIC_FOUNDRY_API_KEY"
```

She sets `ANTHROPIC_FOUNDRY_RESOURCE` to the resource name and `ANTHROPIC_FOUNDRY_API_KEY` to the Foundry key. The `anthropic-version: 2026-10-21` header is the same one used in a direct Claude API request.